`content` is the field of a memory version that holds the memory's UTF-8 text as it stood at that version, in the beta Claude Managed Agents memory store API on Amazon Bedrock. It is a string or `null`. Three conditions make it `null`: the request used `view=basic`, the version's `operation` is `deleted`, or the version has been redacted. Passing `view=full` addresses only the first of these conditions.